Auto-reload, the Claude Console setting that adds credits to an organization's purchased balance, looks only at that purchased balance. In an organization linked to a Claude Max, Ultra, or Team plan, it reloads once the purchased balance reaches the chosen threshold, even if the plan's included API credits haven't been used up. The spending order is separate from that trigger: included credits are drawn down first, and purchased credits are used after them.